**Q: I'm counting how many Compliance Access Keys can currently reach our data. Is the length of `api_keys` in the Compliance API's effective settings response the right number?**

It can overcount, because the array deliberately keeps two kinds of keys that no longer have access.

Deactivated keys stay in the list with `is_active: false`, which lets you review the keys that had access in the past. Keys whose only scope is `read:compliance_org_settings` stay as well. That scope, which the effective organization settings endpoint required before June 30, 2026, has been retired and grants no access, but such keys remain visible for audit and cleanup.

For your count, skip entries where `is_active` is `false` and entries whose `scopes` array contains nothing except the retired scope.